**Q: Our Code retention period in Claude Desktop on 3P skips remote sessions. Can SSH and WSL ones be cleaned up as well?**

Yes. Turn on the boolean key `codeSessionRetentionIncludeSshAndWsl` ("Delete idle SSH and WSL Code sessions"), available since version 18.19841.0. It needs `codeSessionRetentionDays`, the Code retention period, to be set. SSH and WSL Code sessions are then permanently deleted once they have been idle for that period plus 7 days, so a 30-day period means 37 idle days.

Sessions that have already expired go at once. Files on the host and in WSL stay, transcripts included, but if the host has no transcript, the conversation is gone. The setting may also end idle Claude Code on SSH hosts.